**Allow network egress** is a toggle under **Code execution** in **Organization settings > Capabilities** that an Owner uses to restrict the hosts Cowork can reach from shell commands. Cowork (local mode) in Claude Desktop runs those commands in a virtual machine (VM) on the member's computer. With the toggle off, the VM reaches only `anthropic.com` and `claude.com` hosts, plus the organization's OpenTelemetry collector if Cowork monitoring is set up. Web search and connectors are unaffected.